**Q: My Telegram bot is connected to Claude Code. How do I link my own account and stop other people from DMing it?**

Pair your account, then set the allowlist policy. These are the last steps for the Claude Code Telegram channel, a research preview plugin that pushes messages into your running session.

With Claude Code running with `--channels`, open Telegram and send any message to your bot. It replies with a pairing code. Back in Claude Code, run:

```
/telegram:access pair <code>
```

Next, lock down access so that only your account can send direct messages:

```
/telegram:access policy allowlist
```

If the bot never replies with a code, check that you started Claude Code with `claude --channels plugin:telegram@claude-plugins-official`.